A client deciding whether to reuse an MCP result needs two answers: for how long, and for whom. The 2026-07-28 Model Context Protocol specification gives each its own field, modeled on HTTP's `Cache-Control` header. Duration works like `max-age` and is an integer number of milliseconds during which the result MAY be treated as fresh; that field is `ttlMs`. Who may cache works like HTTP's `public` and `private` directives and is either `"public"` or `"private"`; that field is `cacheScope`.